**`available_on_other_model`: valid on `/v1/messages`, not in batches**

`available_on_other_model` identifies a kind of resumption token in the Resumable Messages beta of the Claude API. A refusal on `/v1/messages` can return one so that the turn can be retried on another model. The Message Batches API doesn't accept this token. The place to send it is `/v1/messages`, the same endpoint that returned the refusal.